**A displayed region that the server no longer enforces**

An existing agent on a self-hosted Claude Managed Agents server can show a pinned region while that pin has no effect. This happens after the server moves from `anthropic` (the Claude API) to another inference provider: the agent keeps working, the region is still shown, and the server silently ignores it. The field involved is `inference_geo`. Since no warning will flag a mismatch, compare your agents' pinned regions with where the new provider runs ahead of the move.